**Claude screens purchases in our payment flow, and the buyer just sees a yes or no. Buyers never type anything to it. Is that promptable?**

What you describe matches a typical fraud check, which Claude Platform classifies as a non-promptable offering. The reason is limited instructions and output, so both sides of the exchange are constrained. On the input side, all the end customer does is make a purchase. On the output side, all they get back is "Approved" or "declined". Classification follows what end customers can do, so if your screening step ever lets buyers do more than the typical version, classify it again based on that behavior.